Non-duplication and reference availability are gates 4 and 5 of the propose-detectors step in the fraud-detection skill of Anthropic's anthropics/healthcare repository. Non-duplication requires that the existing detectors D1-D22 not already cover the candidate, which is checked by reading the headers of the `scripts/dNN-*.js` files. Reference availability requires that the table the candidate cites be in reference.duckdb, or else that REFERENCE-DATA.md say where to fetch it.